A farm-equipment rental marketplace already has an agent defined with GitHub's MCP server. What the developer needs now is the call that starts a run with the code in place and the pull request tooling authorized.

In Claude Managed Agents, both go on session creation. `resources` mounts the repository, and `vault_ids` attaches a vault containing the GitHub MCP OAuth credential. With the TypeScript SDK:

```ts
const session = await client.beta.sessions.create({
  agent: agent.id,
  environment_id: envId,
  vault_ids: [vaultId],
  resources: [
    {
      type: 'github_repository',
      url: 'https://github.com/owner/repo',
      authorization_token: process.env.GITHUB_TOKEN,
      checkout: { type: 'branch', name: 'main' },
    },
  ],
});
```

`GITHUB_TOKEN` here is the repo clone token used for git operations; it is not the MCP auth, which comes from the vault. The `checkout` value selects the `main` branch, and the repo is cloned before the agent begins.